A music teacher's nephew is coding her lesson app and wants incoming messages turned into ordinary strings, logged with the sender's name, and passed to his own code without tripping on empty pointers. `CommandHandler::OnCommandReceived`, in the Zoom plugin's Windows example for the Zoom Video SDK (Anthropic's knowledge-work-plugins repository), handles messages from the command channel in that order. It ignores the call if the sender or the command is null. It converts the `const zchar_t*` command into a `std::wstring`, logs it with `sender->getUserName()`, and then calls the registered message handler, but only if one has been set.

```cpp
void CommandHandler::OnCommandReceived(IZoomVideoSDKUser* sender, const zchar_t* command) {
    if (!sender || !command) return;

    std::wstring cmdStr(command);
    std::wcout << L"Command from " << sender->getUserName()
               << L": " << cmdStr << std::endl;

    if (m_callback) {
        m_callback(sender, cmdStr);
    }
}
```

He registers his handler with `SetMessageHandler`.